**`/plugin` and the built-in interface features of Claude Code 2.1.333**

`/plugin` is the Claude Code command for managing plugins, and from version 2.1.333 it can switch off several interface features. That release converted four features into built-in plugins: the terminal progress bar, `/radio`, spinner tips, and the busy mark in the tab title. It separately made the spinner words and turn-end words a built-in mod, which is turned off in the same place. The progress bar also changed behavior in this release and now follows the tab's busy status.